**Giving a model background data from an MCP server**

Sometimes a model needs information to work with, for example the contents of a file, a response from an API or records in a database. A server that speaks the Model Context Protocol (MCP) can expose such data, from these or any other source, in a structured form. The AI application fetches the data and hands it to the model as context. The MCP building block that serves this purpose is called a resource.